**Briefing: the tool inventory of the Canva connector for Claude**

*Subject.* Canva is a connector listed in the Claude marketplace on claude.com. Its tagline reads "Search, create, autofill, and export Canva designs", and those are actions that users carry out from Claude after adding it.

*Size.* The connector provides 17 tools, meaning named operations that Claude can call against Canva. Sorted by what their names refer to, they divide as follows:

- Finding and reading designs: 6 tools
- Exporting: 3 tools
- Folder organization: 3 tools
- Importing: 2 tools
- Design generation: 2 tools
- Commenting: 1 tool

*Largest group.* Finding and reading accounts for more tools than any other area. Its members are `search-designs`, `search`, `fetch`, `get-design`, `get-design-pages` and `get-design-content`. Both `search-designs` and `search` appear as separate entries in the list.

*Smallest group.* Commenting has a single tool, `add-comment-thread-to-design`.

*Beyond the tagline.* The four verbs in the tagline do not mention folders or comments, yet the tool list covers both. Besides the commenting tool, there are three for folders: `create-folder`, `move-item-to-folder` and `list-folder-items`. These four tools make up the part of the inventory concerned with organizing designs and commenting on them.